# Worked Example: Small Multiples for Seven Categories

Small multiples are a grid of little charts, one per category. This example traces the pattern from the data-visualization skill of Anthropic's Data Analyst plugin through a pandas DataFrame `df` holding seven categories.

```python
import matplotlib.pyplot as plt

PALETTE_CATEGORICAL = ['#4C72B0', '#DD8452', '#55A868', '#C44E52', '#8172B3', '#937860']

categories = df['category'].unique()
n_cats = len(categories)
n_cols = min(3, n_cats)
n_rows = (n_cats + n_cols - 1) // n_cols

fig, axes = plt.subplots(n_rows, n_cols, figsize=(5*n_cols, 4*n_rows), sharex=True, sharey=True)
axes = axes.flatten() if n_cats > 1 else [axes]

for i, cat in enumerate(categories):
    ax = axes[i]
    subset = df[df['category'] == cat]
    ax.plot(subset['date'], subset['value'], color=PALETTE_CATEGORICAL[i % len(PALETTE_CATEGORICAL)])
    ax.set_title(cat, fontsize=12)

for j in range(i+1, len(axes)):
    axes[j].set_visible(False)

fig.suptitle('Trends by Category', fontsize=14, fontweight='bold', y=1.02)
```

**Grid size.** Columns are capped at three, so `n_cols` is 3 and `n_rows` is `(7 + 3 - 1) // 3`, which equals 3. The figure size comes to 15 by 12.

**Axes.** Because there is more than one category, `axes.flatten()` runs. A single category would take the `[axes]` branch.

**Colors.** The palette has six entries, so the seventh panel (index 6) wraps around to `'#4C72B0'`.

**Leftovers.** Nine subplots exist and seven are used, so two are hidden with `set_visible(False)`. The overall title is placed at `y=1.02`.

Setting `sharex` and `sharey` makes all panels share their axes, which matches the skill's accuracy rule that compared charts use the same axis range. The same rules ask for labeled axes and, when data is uncertain, error bars, confidence intervals or ranges.

For layout, the skill says to leave white space between charts and to remove gridlines, borders and backgrounds that carry no information. Categories are sorted by value and not alphabetically, unless they have a natural order such as months or stages.